`ant beta:environments:work stats` reads the queue state of a self-hosted Claude Managed Agents environment (beta) from the CLI. The SDK equivalents are `$client->beta->environments->work->stats()` in PHP, `client.beta().environments().work().stats()` in Java and Rust, `client.Beta.Environments.Work.Stats()` in Go and C#, and `client.beta.environments.work.stats()` in Python, TypeScript and Ruby. The Python method takes the environment ID:

```python
import os

import anthropic

client = anthropic.Anthropic()

stats = client.beta.environments.work.stats(os.environ["ANTHROPIC_ENVIRONMENT_ID"])
print(f"depth={stats.depth} pending={stats.pending}")
```